**Revoking sessions to end a Microsoft 365 connector sign-in**

Revoking a member's sessions in the Entra admin center ends their sign-in to the Claude for Government Microsoft 365 connector. On Claude Desktop 1.49585.0 or later, this takes effect within minutes where Microsoft's Continuous Access Evaluation applies. Where it doesn't apply, and on earlier versions, the revocation takes effect once the member's current access token expires. On the brokered sign-in path there is another option: remove the account from the device in Windows Settings (**Accounts > Access work or school**) or in macOS Company Portal.